# Walkthrough: one developer's identity through a Claude apps gateway

Follow a single sign-in from the Claude Code CLI through a Claude apps gateway to the organization's OpenID Connect (OIDC) identity provider, or IdP.

The CLI begins with the RFC 8628 device grant. The developer types a code into the gateway's device-verification page, which enforces same-origin POST and limits attempts per IP address, following RFC 8628 §5.1.

Next, the gateway exchanges an authorization code with the IdP. Proof Key for Code Exchange (PKCE) runs in the default configuration, which makes an intercepted code useless. If the gateway connects to the IdP by hostname, the address check that blocks destinations such as cloud-metadata addresses moves to your forward proxy for the IdP requests it carries. Proxy-only egress shifts the check the same way. In both setups the proxy must refuse the blocked destinations.

The IdP then returns a signed id_token, and the gateway trusts it. A malicious provider could assert any identity this way. That threat falls outside the gateway's design and is yours to secure.

The developer ends up holding a short-lived JSON Web Token (JWT) and no raw upstream key. Laptops aren't trusted, even though the gateway sits inside the network perimeter.

Email, groups and `sub` reach the CLI, which stamps them on its OpenTelemetry Protocol (OTLP) exports. With `forward_user_identity` on, the gateway also passes the email and IdP subject to your proxy as headers. At no step does the gateway send this identity data to Anthropic.